Client acquisition and retention are being driven by an analysis capability built on Claude, according to Henry Lindemann, the COO and co-founder of BlueFlame AI. Lindemann claimed that the capability lets BlueFlame do "something unique in the market" and that it proves generative AI "really works for investment firms." His remarks appear in Anthropic's customer case study of the company.